Kenji ships a travel-itinerary app to Claude and to other AI hosts. In Claude it opens beside the chat without a click, thanks to one line that his server returns. He searches the SDK's types for that line, finds nothing, and wonders whether he can promise the same behavior everywhere.

The line in his MCP App's resource is this:

```json
"_meta": { "ui": { "preferredDisplayMode": "fullscreen" } }
```

`preferredDisplayMode` asks Claude to open a view, one rendered instance of the app's UI, in the side panel without a click. It is an extension to `_meta.ui`. It isn't part of the MCP Apps specification or of the MCP Apps SDK's types, which explains the empty search. Kenji shouldn't expect other hosts to read it, so he can't promise the behavior outside Claude. The place where the field is declared can also change.